**When nothing narrows the request or the result**

Users of a coding assistant request whatever they want and are handed the code Claude writes. Neither side of that exchange is narrowed by the product. Being able to draw nearly anything out of Claude, whether an essay, code, or a video of any scene, is what Claude Platform means by open-ended output. Since these users also write their own instructions, the coding assistant is classified as a promptable offering.